A missing browser build during automation in a Claude Managed Agents (beta) `cloud` environment can come from adding another version of Playwright, since that version searches for a build absent from the container. A script targeting WebKit or Firefox also finds no browser, as the sandbox ships neither. The way to avoid both problems is to drive Chromium with the Playwright packages that come pre-installed.